**Q: What marks the end of Claude's code run?**

I'm building a run viewer and want to display printed text, error text and the exit code. What block should my parser look for?

**A:** Look for `code_execution_tool_result`. In programmatic tool calling on the Claude API, where Claude's container code calls your tools (version `code_execution_20260120` or later), this block arrives once every tool call is answered and the code has finished:

```json
{
  "type": "code_execution_tool_result",
  "tool_use_id": "srvtoolu_xyz789",
  "content": {
    "type": "code_execution_result",
    "stdout": "Analysis complete. Top 5 customers identified from 847 total records.",
    "stderr": "",
    "return_code": 0,
    "content": []
  }
}
```

Its `tool_use_id` points to the code execution call (the `srvtoolu_...` ID), not to any of your tools' calls. The nested `code_execution_result` object carries four fields for your viewer: `stdout`, `stderr`, `return_code` and `content`.